**Q: What kinds of unusual input and failure does the test suite of Anthropic's Browser Use Demo (claude-quickstarts) try to catch?**

Its README sorts the edge cases into five categories:

1. **Boundary conditions:** empty strings, lists and dictionaries, single item collections, maximum size inputs (100k+ character messages) and Null/None values.
2. **Type mismatches:** wrong types for expected fields, missing required fields, extra unexpected fields and invalid message structures.
3. **State inconsistencies:** tools referenced but not in session_state, partially initialized state, concurrent modifications and corrupted state.
4. **Error conditions:** import errors, asyncio exceptions, environment variable errors, lambda evaluation failures and Base64 decode errors.
5. **Performance edge cases:** message histories of 1000+ messages, content nested 100+ levels deep, circular references, and Unicode and special characters.